Directory provisioning is the source of truth in Claude for Government for as long as it is connected. A seat tier or role that an owner sets by hand on the Users page can be overwritten at the next reconciliation, the pass that applies directory data to the user list. This includes setting the tier to **Unassigned**. Permanent changes should be made in the directory or in the organization's group mappings instead.